**Q: What improvements does the Zoom plugin's guide say you get from co-browsing help on forms?**

A: Four benefits are claimed in the Form Completion Assistant use case of the partner-built Zoom plugin, which describes agents guiding customers through complex forms live with the Zoom Cobrowse SDK. According to it, form abandonment falls from 35% to 8%. Completion time falls from 15 minutes to 8 minutes, which it expresses as 47% time saved. Submission errors drop by 75%; elsewhere in the guide the averages are given as 3.2 errors per form without assistance and 0.8 with it. Customer satisfaction (CSAT) is put at 4.7/5. These numbers are the guide's own claims about co-browsing form assistance.